Anthropic's pages on storage and keys were open in three browser tabs, and none of them matched what the developer saw in AWS. The product is a subtitle-editing tool for a film post-production house, running Claude on Amazon Bedrock, and the developer had started adapting the instructions by guesswork.

Guessing is unnecessary. The other pages in Anthropic's guide to Enterprise Frontier Safeguards (EFS) describe the Claude Console, while EFS on Bedrock is set up through AWS. For Bedrock, AWS's setup guide is the reference for the initial setup and also for storage, keys, and Safety Cases: https://docs.aws.amazon.com/bedrock/latest/userguide/anthropic-efs-enterprise-data-controls.html.

EFS on Bedrock is in beta, and during the beta some controls and data retention can differ from Anthropic's description. AWS is the party to ask about those differences.